Google Cloud (Anthropic managed) exposes Claude's Cancel a Message Batch endpoint under `https://claude.googleapis.com`, with the project and the workspace ID placed in the URL path ahead of `/invoke/v1/messages/batches/$MESSAGE_BATCH_ID/cancel`:

```bash
curl https://claude.googleapis.com/v1/projects/$ANTHROPIC_GOOGLE_CLOUD_PROJECT/locations/global/workspaces/$ANTHROPIC_GOOGLE_CLOUD_WORKSPACE_ID/invoke/v1/messages/batches/$MESSAGE_BATCH_ID/cancel \
    -X POST \
    -H 'Content-Length: 0' \
    -H 'anthropic-version: 2026-10-21' \
    -H "Authorization: Bearer $(gcloud auth application-default print-access-token)"
```

The location segment is `global`. The POST has an empty body, and the bearer token in the `Authorization` header comes from `gcloud auth application-default print-access-token`.